**Dry-run audit before a model bump?**

*Code freeze this week, so nothing in the repo may change. I still need to tell my lead how much work moving from Claude Sonnet 5.5 to Claude Sonnet 5.6 will be. Is there a shortcut?*

Give Claude this command:

```text
/claude-api list what breaks moving to claude-sonnet-5-6. Don't edit code.
```

Claude then checks what would break when your code moves to Claude Sonnet 5.6. The command asks for a list of the breakages, names the target by its model ID, `claude-sonnet-5-6`, and ends with an instruction not to edit code. That last sentence is what suits your freeze: you get the findings to report while the files stay as they are.